**Q: Our CI script calls a custom command through `claude -p`. If the command's shell step fails, Claude Code still exits 0, so I have to parse the output to notice, correct?**

Not since Claude Code 2.1.346. That release changed `claude -p` with text or JSON output so that it exits with status 1, where it used to exit with 0, when a skill or custom command can't build its prompt. A failing shell command inside the skill or custom command is the example the changelog gives.

On 2.1.346, your script can detect this kind of failure from the exit status. Keep in mind that a job which used to pass with status 0 in that situation will now see status 1.